**People were clearly chatting yesterday afternoon, but our Activity Feed export shows zero `claude_chat_viewed` events for those hours. Did we lose data?**

That gap alone doesn't show it. In Anthropic's Compliance API, the `claude_*_viewed` activity types, including `claude_chat_viewed`, follow the loading pattern of each app. A stretch of time can therefore contain chat messages and no `claude_chat_viewed` activities without anything being missing.

More generally, the volume of activities in the Activity Feed is not a completeness check. To establish that you have everything, depend on the paginated traversal itself, fetching pages until `has_more` is `false`, together with an overlap or reconciliation pass. Because overlapping reads can return records you already hold, deduplicate them on the activity `id`.